A newly hired systems administrator inherited an automation key with no notes about what it may do. When her script to update the Claude Desktop settings was denied, she began messaging former teammates to ask which permissions the key carried.

The response body answers that. When the Admin API endpoint `https://api.anthropic.com/v1/organizations/desktop_config`, which serves the Enterprise Admin Console configuration, returns `403` because of a missing scope, its message lists the scopes the key has and the one required. For this endpoint, reading needs `read:desktop_config` and replacing needs `write:desktop_config`.

To see the message, she runs curl 7.76 or later with `--fail-with-body`, because `--fail` discards it. She then gives the required scope's name to the Primary Owner, who creates keys under **Organization settings > API**. A `403` can also mean the key isn't an organization-level key.